A 400 response carrying `error.details.error_code: "async_tools_unsupported"` means Claude Managed Agents refused to create a session with async tools, the option that lets an agent work while tool calls run. Either a model lacks support, or async tools aren't offered to the caller, or they aren't offered for that session's configuration. Send the create again with `async_tools` removed, and let the user know. The Python SDK retry looks like this:

```python
session = client.beta.sessions.create(
    agent=AGENT_ID,
    environment_id=ENVIRONMENT_ID,
)
```